**We're on a smaller Claude plan and heard about the Claude Tag API. Can we just start calling it, and is there anything special to send?**

Only Claude Enterprise organizations can use the Claude Tag API, which is in beta. If your organization is one, each request also has to opt in to the beta with this header:

```text
anthropic-beta: experimental-claude-tag-2026-10-21
```

Two conditions make every endpoint answer `404`: the header is absent, or the API isn't enabled for your organization. When you see `404` everywhere, confirm that the header value matches exactly, and then confirm that your organization is a Claude Enterprise organization.